**Mercari's AI usage figures in Yu Nakai's Code w/ Claude 2026 session**

Mercari was the subject of Yu Nakai's session at Code w/ Claude 2026, and the session description gave two adoption figures for the company. It reported that 100% of Mercari's employees used AI and that 70% of its production code was AI-involved. The description paired those numbers with a problem: expertise at Mercari had become trapped in individual chat logs. The session was titled "Toward human-on-the-loop: How Mercari is transforming our software development into AI-native."